Code running in a cloud sandbox whose networking is set to `limited` can have some of its Claude API calls rejected because of where they come from. This behavior is known as the Claude API restrictions in limited sandboxes. It falls under Claude Managed Agents, which has beta status and uses the beta header `managed-agents-2026-04-01`.